Labeling a Managed Agents session "Order #1234 inquiry" on Google Cloud (Anthropic managed) takes one command, given shell variables for the Google Cloud project, the workspace ID and the session ID, plus `gcloud` to print an access token:

```bash
curl https://claude.googleapis.com/v1/projects/$ANTHROPIC_GOOGLE_CLOUD_PROJECT/locations/global/workspaces/$ANTHROPIC_GOOGLE_CLOUD_WORKSPACE_ID/invoke/v1/sessions/$SESSION_ID \
    -H 'Content-Type: application/json' \
    -H 'anthropic-version: 2026-10-21' \
    -H 'anthropic-beta: managed-agents-2026-04-01' \
    -H "Authorization: Bearer $(gcloud auth application-default print-access-token)" \
    -d '{"title": "Order #1234 inquiry"}'
```

No workspace header is sent. The trailing `/v1/sessions/$SESSION_ID` marks this as the beta Update Session operation.